**Q: I assumed MCP forces clients to render argument suggestions as a dropdown. Our app has no dropdowns anywhere. Are we non-compliant if we support completion?**

No. Completion, the Model Context Protocol (MCP) feature that suggests values for prompt and resource template arguments, comes with no required user interaction model in the 2026-07-28 specification. It is designed for interactive experiences similar to code completion in an IDE, and a dropdown or popup menu that users filter and pick from as they type is one example of that. The example is not a rule. Your implementation is free to expose the suggestions through whatever interface pattern suits your application.